**What's the recommended way to lock down the token our GitHub Actions job uses to publish to the MCP Registry?**

There are three recommended measures, from weaker to stronger:

1. Keep the token as a GitHub **Environment secret**, not a repository or organization secret.
2. Limit that environment to your default branch and/or release tags using a deployment branch rule, and require pull request reviews on that branch. Then only reviewed, maintainer-approved code reaches the token.
3. Strongest: add a **required reviewer** to the environment, so every publish waits for a person to approve it explicitly.

The first step works only when the environment is actually configured, since declaring `environment:` in the job protects nothing by itself. These measures matter because an organization token can overwrite any server under `io.github.<org>/*`. The MCP Registry is in preview.